# Troubleshooting managed settings in Claude Code sessions behind Claude apps gateway

Claude apps gateway is a self-hosted service that signs developers in with a corporate identity provider (IdP) and forwards their Claude Code requests to a model provider. The three symptoms below involve its settings and access rules.

## Settings from the claude.ai admin console have no effect

**Cause.** Only one sign-in is active in Claude Code at any time, and a gateway sign-in replaces a Claude for Teams or Enterprise login. Gateway sessions do not fetch the server-managed settings that an administrator sets in the claude.ai admin console.

**Fix.** Deliver those settings from the `managed` block of the gateway's configuration.

## Some signed-in sessions exit at startup

**Cause to check.** The `managed` block contains `forceLoginMethod` or `forceLoginOrgUUID`. Look for them first if the block was filled by copying settings over from the admin console.

**Fix.** Remove both keys from the `managed` block. With them in that block, some signed-in sessions exit as they start.

## Two developers get different models or different settings

**Cause to check.** They belong to different IdP groups. The gateway maps groups to three things: model allowlists, managed settings policies, and upstreams (the model providers it forwards to). Differences between groups are therefore expected.

**Where to look.** The work is split between server and client. Model access is enforced on the gateway, server-side. For settings, the gateway chooses the policy that belongs to the developer's group, and the Claude Code CLI then applies that policy at the managed settings tier. Compare the two developers' group membership in the IdP, then compare what the gateway maps to each group.